An operations lead at an advisory firm notices that a recorded meeting describes a family differently from the firm's client records and asks which version a prep document should trust. The `/pre-meeting` skill in Anthropic's Claude for Financial Advisors plugin answers under the heading "Household is a relationship, not a record."

According to the skill, Zocks, its example meeting-intelligence tool, has no household object. A household there is "the people who usually meet together." For that reason Claude treats the CRM's household record as the book of record, the version that counts, and uses the meeting-intelligence tool only to color it. What a meeting extraction says gets reconciled against the CRM, and no single meeting's extraction is treated as authoritative.